Mutiny's early customer surveys produced three findings about its Claude-powered sales-asset product. Users said it was 4.5x faster for creating sales assets than their previous workflows. Nine out of 10 sales reps said Mutiny gave them an edge in competitive deals. Every respondent rated Mutiny's design quality as meeting or exceeding the bar set by their own designers.